The head of privacy at a streaming service has a team that committed to answering customer data requests faster than the law demands. A new hire asks him which of the two dates a draft response should aim for.

In Anthropic's claude-for-legal privacy-legal plugin, the dsar-response skill looks for the team's own commitment, its internal SLA, in the `## DSAR process` section of this configuration file:

```
~/.claude/plugins/config/claude-for-legal/privacy-legal/CLAUDE.md
```

If that section records an internal SLA tighter than the legal deadline for the Data Subject Access Request (DSAR), the skill uses the internal SLA and notes the legal backstop. The working target is therefore the team's earlier date, with the statutory deadline recorded alongside it. The rule applies only when the internal SLA is the tighter of the two.